An import business uploads a script that converts supplier invoices into its home currency. On a laptop it installs a helper library, then calls an exchange-rate service. Run by Claude through the Messages API, both steps fail.

The script is part of an Agent Skill, and Skills execute inside the container of the code execution tool. That container has no network access, which rules out external API calls such as the rate lookup. It also allows no package installation at runtime, so the script is limited to the pre-installed packages.

The developer can make the rate call in the application's own backend and include the figures in the user message, leaving the Skill to do the arithmetic. The helper library has to be replaced with something already installed; the code execution tool's documentation lists the available packages.